**2 million and 1 million+: two screening figures**

A 2 million patient population is screened for candidates for life-saving interventions, and a population of 1 million+ is screened by protocols built on Claude to find candidates for intervention. The larger number describes the work of Qualified Health and the University of Texas System together. The smaller one refers to The University of Texas Medical Branch (UTMB). Anthropic reports both in its customer case study on Qualified Health.